**Trying sender-constrained tokens for one session**

You can test an HTTP or SSE MCP server with sender-constrained tokens (DPoP, RFC 9449) from the terminal without editing the server catalog. The change is temporary: nothing is saved to the catalog, so a later session begins again from whatever `oauth.dpop` says on that server's entry. It is also not immediate, since it applies the next time you connect. To make the change in the MCP Inspector TUI, select the server, open the Auth tab and press `x`, which toggles **Use DPoP**.